After a failed resilience test, an incident analyst wants to know precisely which tools Claude has for digging into the run, so she can phrase her requests well. Her company uses Steadybit, where a run of a chaos experiment is an execution. The Steadybit connector gives Claude nine tools for executions and metrics:

```
analyze_execution
cancel_execution
get_execution
get_execution_artifact
get_execution_log
get_execution_metric
get_execution_report
list_execution_metrics
list_metric_label_values
```

The connector lets Claude review past executions step by step, read their logs, query the metrics recorded during a run and cancel runs, so she asks it to pull the log and metrics for that execution and explain the failure.